# Reference card: EFS workspace fields in Java, PHP, C#, and Go

Four fields on the Admin API's create-workspace request turn a new Claude Platform workspace into one that belongs to a single customer under Enterprise Frontier Safeguards (EFS), with data in a bucket that the customer holds on Amazon S3 or Google Cloud Storage. The spelling differs by SDK language.

| Field | Java | PHP | C# and Go |
| --- | --- | --- | --- |
| `user_profile_id` | `userProfileId` | `userProfileID` | `UserProfileID` |
| `safeguards_storage` | `safeguardsStorage` | `safeguardsStorage` | `SafeguardsStorage` |
| `transcripts_storage` | `transcriptsStorage` | `transcriptsStorage` | `TranscriptsStorage` |
| `external_key_id` | `externalKeyId` | `externalKeyID` | `ExternalKeyID` |

Java and PHP agree on the two storage names and differ on the ID suffix: Java writes `Id`, and PHP writes `ID`.

**What goes in each field**

- `user_profile_id` takes the ID of the customer's approved user profile. This value creates the link between workspace and customer.
- `safeguards_storage` and `transcripts_storage` both take the customer bucket that you registered. One bucket fills the two fields.
- `external_key_id` takes the customer's encryption key, and only if you registered one.

**Credential.** Make the call with a credential that can attach storage.

**Before you send it**

- The customer on a workspace stays fixed. Giving the workspace and user profile to someone else later would deliver the newcomer's safety data to the original customer's bucket and key.
- A key, once attached, stays attached.
- While EFS is in beta, consult your Anthropic account team before attaching a customer's bucket or registering their key, because the attach can affect whether Transcripts and Safety Cases arrive in your organization's buckets, including your own.